A single team trying out Claude Desktop on 3P (third-party) with Microsoft Foundry, or an administrator building a proof of concept, can take the simplest authentication route: one shared API key. The trade-off is that users are not identified individually. Everyone relies on the same long-lived secret, which reaches them through the managed profile. The administrator supplies that secret in the `inferenceFoundryApiKey` configuration key.